**Q: Once `/ticket-triage` decides a ticket is serious, it escalates the ticket automatically, doesn't it?**

Escalation appears as an offer in the last step of the workflow. After presenting a triage, the ticket-triage skill in Anthropic's customer-support plugin tells Claude to suggest next steps as questions, and the escalation offer reads: "Should I escalate this? I can package it with /customer-escalation." Three other offers sit alongside it. Claude is told to ask whether you want a full response to the customer drafted, whether it should search for more context on the issue, and whether it should check the tracker to see if the problem is a known bug.